**Why a workflow save can fail with an error**

Keeping `~/.claude` under a dotfiles tool doesn't block you from saving a Claude Code dynamic workflow (a subagent-coordinating script) to the personal location, since only a symlinked target file is rejected there. Saving into a project is stricter: any one of `.claude`, `.claude/workflows`, or the destination file being a symlink makes the save stop with an error. Both outcomes come from the symlink check that Claude Code performs on the save location before writing.